**I'm porting our Claude Managed Agents repo-mounting code from Python to Java and C#. What's the complete field list, and do the names carry over?**

The `github_repository` session resource in the Managed Agents beta takes five fields. Two are required: `type`, which must be `"github_repository"`, and `url`. Three are optional: `authorization_token`, `mount_path` and `checkout`.

Some spellings change by SDK. In Java, and also in PHP, the token and path fields become `authorizationToken` and `mountPath`. In C# the five are `Type`, `Url`, `AuthorizationToken`, `MountPath` and `Checkout`. Go matches C# on four of them but writes the repository address as `URL`, fully capitalized, which is easy to miss if you later move between those two languages.